**Describing a specialist agent**

A nonprofit's volunteer developer, Jun, wants a small helper that writes to a manager whenever a reimbursement is too large. He has one paragraph of notes mixing when the helper should act with how it should act. In the Claude Agent SDK for Python, such a helper is a subagent, a specialist that the main agent delegates to, and `AgentDefinition` splits his notes into three fields. The `description` says what the subagent does and when to use it, the `prompt` holds its instructions, and `tools` lists its tools.

```python
from claude_agent_sdk import AgentDefinition

escalator = AgentDefinition(
    description="Escalates over-limit expenses to a manager. Use when the submitted amount exceeds the policy limit for its category.",
    prompt="You escalate over-limit expenses. Draft a one-line note to the manager: include the amount, the category, and how far over the limit it is.",
    tools=["mcp__expense__check_policy"],
)
```

The listed tool is `check_policy` from an MCP server registered as `expense`. Jun passes the definition through `agents=` in `ClaudeAgentOptions`.